**Why folder paths and a user name reach the model provider**

Folder paths, a user name and similar session details travel to the model provider whenever a Claude Desktop on 3P session asks the provider to review what Claude is doing. Every request for that review includes such a description. The review exists so that actions judged risky get blocked, and it is the safety check that belongs to Auto mode.